# Worked Example: Converting One YUV420 Pixel from the Zoom Video SDK for Windows

The Zoom plugin's Windows Video SDK skill (anthropics/knowledge-work-plugins) converts raw YUV420 frames to RGB with ITU-R BT.601 integer math. This example traces one pixel through that conversion.

**Inputs.** A raw frame is a `YUVRawDataI420` object. Its planes come from `GetYBuffer()`, `GetUBuffer()` and `GetVBuffer()`, and its dimensions from `GetStreamWidth()` and `GetStreamHeight()`. Suppose the width is 1280 and the pixel sits at x = 101, y = 51.

**Indexes.** The luma (Y) index is `y * width + x`, giving 51 × 1280 + 101 = 65381. U and V share the index `(y / 2) * (width / 2) + (x / 2)`, which with integer division gives 25 × 640 + 50 = 16050.

**Offsets.** Suppose the planes hold Y = 150, U = 100 and V = 180. Then C = Y − 16 = 134, D = U − 128 = −28 and E = V − 128 = 52.

**Channels.**

- R = (298*C + 409*E + 128) >> 8 = 61328 >> 8 = 239
- G = (298*C − 100*D − 208*E + 128) >> 8 = 32044 >> 8 = 125
- B = (298*C + 516*D + 128) >> 8 = 25612 >> 8 = 100

**Clamping.** Every channel is limited to [0, 255]. These three values pass unchanged, whereas Y = 235 with V = 240 would yield R = 434, which becomes 255.

**Storage.** Each pixel takes three bytes in BGR order for Windows. Starting at 65381 × 3 = 196143, the buffer receives 100 (B), then 125 (G), then 239 (R).

This arithmetic repeats for every pixel. The skill warns that handling raw frames through the Raw Data Pipe is CPU intensive, that YUV conversion can drop frames, that manual rendering may show tearing or artifacts, and that the approach is slower and needs more code to maintain than the Canvas API, where the SDK renders directly.